**Same site limits, different location in your code**

Where does a site restriction for Claude's web tools belong? The answer depends on the product being called. For an agent in Claude Managed Agents (beta header `managed-agents-2026-04-01`), it belongs on the agent toolset, where no list may exceed 64 domains. For a call to the Messages API, it belongs on the `web_search` or `web_fetch` tool within the request. Either way, the field to write is `allowed_domains` for permitted hosts or `blocked_domains` for forbidden ones.